**Error codes in SEP-3415**

SEP-3415, the Model Context Protocol (MCP) Events extension proposal created 2026-10-05, requests five general-purpose error codes. These codes also travel inside `terminated` signals, which tell a client that a subscription has ended, and the client branches on them. `NotFound` and `Unsupported` mean the client should rediscover and resubscribe. `Forbidden` means it should stop. The SEP left open whether the codes should be new allocations or `InvalidParams` with typed `data`.